To decide whether to subscribe or unsubscribe, a Windows Zoom Video SDK application has to know if a remote user's video is currently on. The Zoom plugin's `video-rendering.md` example in `anthropics/knowledge-work-plugins` makes that decision per user within `onUserVideoStatusChanged`. Video that is on leads to `SubscribeToUser(user)`, while video that was turned off leads to `UnsubscribeFromUser(user)`. The deciding value is the `isOn` field of a `ZoomVideoSDKVideoStatus`, read from the user's video pipe:

```cpp
ZoomVideoSDKVideoStatus status = user->GetVideoPipe()->getVideoStatus();
```